**Task chips that refuse to disappear**

In Kenji's agent dashboard, each background task appears as a small chip with a close button. The dashboard runs on the Claude Agent SDK for TypeScript and removes a chip only after the stop request succeeds. When a task had already ended, the request did not succeed, and the chip stayed on screen until the page was reloaded.

The close button sends a `stop_task` control request, which asks the session to stop a task. Version 0.3.163 changed `stop_task` to return success when the target task is already gone, in either the `not_found` or the `not_running` case, so SDK clients can reliably prune stale task chips.

On 0.3.163 or later, Kenji's existing logic works: he removes the chip when the request succeeds. A success response therefore does not prove that the task was still running when the user clicked.